**`launch-radar`**

`launch-radar` is the Claude Managed Agent counterpart of the product-legal plugin in Anthropic's anthropics/claude-for-legal repository. It watches a product roadmap or launch tracker (Jira, Linear, Asana) for launches that need legal review. Its session is directed by a message called a steering event:

```
Scan tracker for launches in next <N> weeks
```

The orchestrator calls three subagents, known as leaf workers: tracker-reader, risk-classifier and memo-writer. Among them, memo-writer is the sole holder of `Write`.